For a film festival's programming tool, a developer is writing one function that opens a live text feed given "whichever agent the curator clicked on". The Claude Managed Agents session has a main agent and several subagents, each in its own session thread, so the function has to choose a URL.

Two stream endpoints accept `event_deltas[]`, the query parameter that enables live previews of text as it is generated:

| Endpoint | What it previews |
| --- | --- |
| `GET /v1/sessions/{id}/events/stream` | The primary thread only |
| `GET /v1/sessions/{sid}/threads/{tid}/stream` | That particular session thread |

A click on the main agent can use the session-level stream. A click on a subagent needs the thread endpoint with that thread's ID, because a connection previews only the thread it reads. `GET /v1/sessions/{sid}/threads` lists the threads. The thread endpoints are beta-gated, and a request without the managed-agents beta header gets a 404.